Forty sandboxes sit in the cluster of a sports-statistics startup, and only some belong to sessions newer than the backup being restored. The engineer needs a table that ties each one to a session and a date.

On Kubernetes, self-hosted Claude Managed Agents exposes this through `sandboxclaims`. He puts the environment's namespace after `-n` and prints the name, session ID label, sandbox name and creation time:

```bash
kubectl -n cma get sandboxclaims -o 'custom-columns=NAME:.metadata.name,SESSION:.metadata.labels.anthropic\.com/session-id,SANDBOX:.status.sandbox.name,CREATED:.metadata.creationTimestamp'
```

The `SANDBOX` column gives the name to use when copying a session's `/workspace` files, and `CREATED` shows each row's creation time. In a restore, the sessions at risk are those created since the backup.

Google Kubernetes Engine (GKE) differs in two ways. The command uses `sandboxes` in place of `sandboxclaims`, and the sandbox name comes from the `NAME` column.